**Decision guide: which `group_by[]` dimension answers your question?**

Get Token Usage By Dimension (`GET /v1/organizations/analytics/usage`) in the Claude API returns one row per combination of the dimensions named in `group_by[]`. A dimension's field in the row's `group` object stays empty unless you name it there. The endpoint is in beta, takes an API key with the `read:analytics` scope or an Admin API key, and is not available with HIPAA readiness enabled.

| Your question | Group by | What the field holds |
|---|---|---|
| Which team used the tokens? | `rbac_group_id` | A tagged `rbac_group_...` ID |
| Which agent session used them? | `session_id` | The Claude Managed Agents session |
| How much ran in each speed mode? | `speed` | `fast` or `standard` |
| Which user profile was named? | `user_profile_id` | A tagged `uprof_` ID |
| Which cost code applies? | A tag | Values in `tags`, by namespace |

**Choose `rbac_group_id`** when you will join with activity data or drill down afterwards. The activity resources use the same ID for an RBAC group (team), and it works as an `rbac_group_ids[]` filter value. Team rows can overlap, so they are not a way to compute a total.

**Choose `session_id`** for Claude Managed Agents work. Usage outside a managed session reads null.

**Choose `speed`** to compare the two inference speed modes.

**Choose `user_profile_id`** when usage is attributed to user profiles. Usage that named none has a null value.

**Choose a tag** when your labels carry the breakdown. A row looks like `{"claude_project": {"cost_code": "CC4410"}}`, and the inner value is null where the usage has no value for the key. Because keys match ignoring case, the returned key may be cased differently from the one you sent.